**`tool_runner` sends no confirmations and shows no messages**

`client.beta.sessions.events.tool_runner(...)`, the Claude Managed Agents session tool runner in the Python SDK's beta namespace, executes allowed custom tools, sends their results and reconnects. It never emits a `user.tool_confirmation` event, and the agent's messages don't reach your code through it. Your application therefore keeps a separate event loop, written with the async client `AsyncAnthropic`. That loop sends the `user.message` and decides on paused calls. Its check for `evaluated_permission == "ask"` must cover `agent.custom_tool_use` events too, while execution stays with the runner.

```python
paused = (
    event.type in ("agent.tool_use", "agent.mcp_tool_use", "agent.custom_tool_use")
    and event.evaluated_permission == "ask"
)
```